During a design review, a security engineer named Aisha asks whether Claude Desktop guarantees that SSH sessions on Amazon Bedrock always run through the company's launcher, the program on the host that starts Claude Code. The team has turned on `claudeCodeProcessWrapperEnabled` and considers the question settled.

Claude Desktop can't give that guarantee. It learns about the launcher from the SSH host itself, as the account that signed in. That leaves two things it can't confirm: that a host reporting no launcher really has none, and that the launcher it finds belongs to the organization. When it finds none, a new session can sign in with the host's AWS profile. Aisha's team should put its own controls on the host to keep Claude Code from running without the company's launcher.